A gateway or model provider might not be ready to deliver Auto mode verdicts (the provider's per-action decisions) when Claude Code's built-in safety check ends on February 16, 2027. In that case the Claude Desktop administrator takes Auto mode out of both tabs by disabling `autoModeEnabled`, labeled **Allow Auto mode**. A second step applies only if Claude tab turns keep failing in **Manual** mode: disabling **Server-side Auto mode checks** as well. Each user has to quit Claude Desktop and open it again for either change to take effect.